**My teammates want to use the MCP Inspector running on my box. Can I bind it to my LAN address and switch off auth so they don't have to deal with tokens?**

No. Never combine `DANGEROUSLY_OMIT_AUTH`, the variable that disables the API token check, with a non-loopback bind. In MCP Inspector v2, turning auth off lets anything that reaches the port spawn processes as you and use the OAuth tokens the Inspector holds, and a LAN bind extends that reach to other machines. To share the Inspector, place a real access-control boundary in front of it. An authenticating reverse proxy, an SSH tunnel or a private network all serve that purpose. The token alone isn't such a boundary, because the served page discloses it.